A head of IT at a logistics company has watched a handful of AI agents turn into dozens. She wants to know which agent touched which system and to limit what each one can do, and she wonders whether there is a common way to do this that isn't tied to one vendor.

On December 8, 2026, Anthropic introduced support for Workload Authorization Grant (WAG), an open standard built on OAuth, the standard most apps already use to grant access. WAG lets agents access tools and systems with a traceable identity and scoped access, meaning access limited to the agent's permissions. Anthropic says this gives enterprises more control and visibility over their agents and makes it easier to scale them securely. At introduction, WAG was supported in beta in Claude Tag and Claude Managed Agents.